**Is rejecting a Claude Enterprise member's usage request a DELETE on the request? And which scope does my key need?**

It's a POST to a dedicated action. The Spend Limits API denies a pending spend limit increase request through `POST /v1/organizations/spend_limit_increase_requests/{id}/deny`, using an Enterprise Admin API key with the `write:spend_limits` scope. From the Python SDK:

```python
import anthropic

client = anthropic.Anthropic()

increase_request = client.beta.organization.spend_limits.increase_requests.deny(
    "slir_01AbCdEfGhIjKlMnOpQrSt", suppress_notification=True
)
print(increase_request.id, increase_request.status)
```

Leave out `suppress_notification=True` if you want the default behavior, in which Anthropic emails the member about the denial. A `denied` request is terminal, but the member may file a new one right away, since only a `pending` request blocks another. The API serves Claude Enterprise organizations only.